**While I'm driving Claude's cloud browser myself, is Claude locked out completely? I figured that means my typing is private.**

Only half of that is right. Once you take control of the cloud browser (the beta browser on Anthropic's servers, rolling out on Pro, Max, and Ultra plans), Claude can't operate it until control returns. Your input isn't private during that time, however, because Claude can see what you enter.

Claude can also see whichever pages remain open at the moment the browser goes back to it. Anthropic tries to hide passwords, card numbers, card security codes, and one-time codes, but that depends on how each website is built, so don't count on it.